**Q: I wrote my frame-handling class for the Zoom Video SDK. How do I hook it up to one particular participant's video?**

Subscribe it to that user's video pipe. In the Zoom plugin's Linux Video SDK guide, in Anthropic's knowledge-work-plugins repository, the code takes an `IZoomVideoSDKUser*` obtained from a callback and calls `GetVideoPipe()` on it. That returns an `IZoomVideoSDKRawDataPipe*`, the Raw Data Pipe that delivers the user's uncompressed YUV420 frames. Calling `subscribe` on the pipe with a resolution and the delegate completes the link:

```cpp
IZoomVideoSDKUser* user = /* from callback */;
IZoomVideoSDKRawDataPipe* pipe = user->GetVideoPipe();
pipe->subscribe(ZoomVideoSDKResolution_720P, new VideoRenderer());
```

Here `ZoomVideoSDKResolution_720P` is the example's resolution, and `VideoRenderer` is a class implementing `IZoomVideoSDKRawDataPipeDelegate`, the interface whose callbacks receive the frames.